**Q: Are admin, manager, user and viewer the roles Zoom itself enforces? I saw them in the Zoom plugin for Claude.**

No. Those four roles are an example of role-based access control for your own backend, and they are not Zoom's internal authorization mechanism. The authorization-patterns reference in the partner-built Zoom plugin (anthropics/knowledge-work-plugins repository) defines them in a JavaScript object named `ROLES`, where each role has a list of allowed OAuth scopes and a description:

- `admin`: "Full administrative access"
- `manager`: "Manage meetings and view users"
- `user`: "Manage own meetings and recordings"
- `viewer`: "View-only access"

One entry looks like this:

```javascript
viewer: {
  scopes: [
    'meeting:read',
    'recording:read'
  ],
  description: 'View-only access'
}
```

The object shows one way to structure authorization logic in an application that calls the Zoom API.